**`thinking: {"type": "adaptive"}`**

The Messages API setting `thinking: {"type": "adaptive"}` lets you use thinking on a Claude 4.6 or later model that has thinking off by default. The model `claude-opus-5-6` has thinking on by default, so its requests don't need the setting in order to think. In the Python SDK, pass it as an argument, where `model_id` names a Claude 4.6 or later model whose default is off:

```python
message = anthropic.Anthropic().messages.create(
    model=model_id,
    max_tokens=1024,
    thinking={"type": "adaptive"},
    messages=[{"role": "user", "content": "Can you describe LLMs to me?"}],
)
```